# The Custom Tool Call as a State Machine (Managed Agents, Rust SDK)

Treating each custom tool call as a small state machine makes the Rust client for Claude Managed Agents (beta, under `client.beta()`) easier to reason about. A custom tool is executed by the client, and a call enters the machine as an `AgentCustomToolUse` event.

Two collections hold the state. `approved` is a `HashMap` keyed by `call.id`, holding calls that the client allowed and that wait for the server to echo the confirmation. `closed` is a `HashSet` of IDs that already have a result.

| Trigger | Condition | Client action |
|---|---|---|
| Call arrives | ID is in `closed` | Skip it |
| Call arrives | `evaluated_permission` is `Allow` | Run now, send the output |
| Call arrives | `Ask`, client allows | Confirm with `Allow`, insert into `approved` |
| Call arrives | `Ask`, client refuses | Confirm with `Deny`, store nothing |
| Call arrives | `Deny` | Send nothing; the server answers |
| Call arrives | `None` or unrecognized | Do not run; return an error |
| `UserToolConfirmation` | `result` is `Allow`, call found in `approved` | Remove it, run, send the output |
| `UserCustomToolResult` | Always | Remove from `approved`, add to `closed` |

Only two rows execute the tool, and both send the `String` output with `user_custom_tool_result(&call.id, output)`. Neither applies to a call that has a result already. The first row exists because the server's result can reach the client ahead of the call that it belongs to.

No path leads from a denial to execution, whether the server or the client denied the call.

For the unknown-permission row, a catch-all arm in the match on `&call.evaluated_permission` does the work:

```rust
other => {
    let problem = format!("Not running {}: its permission is {other:?}", call.id);
    return Err(anthropic::Error::other(problem));
}
```

That return ends the client's loop. The session itself stays open.